Augmentation, in Claude Academy's course "AI Fluency: Framework & Foundations", is the way of engaging with AI in which the person and the AI collaborate. They act as partners in two areas: creative thinking and task execution. It is one of three ways of engagement that the course introduces, the other two being Automation and Agency.